# Verifiable React: Verification as Runtime Observation

Verifiable React is a small todo app written with Vite and React. It forms phase 3 of the "How We Claude Code" workshop sample in Anthropic's GitHub repository anthropics/cwc-workshops, in the folder `how-we-claude-code/phase-3-verify`. The sample is not maintained and does not accept contributions. Its organizing idea is that every piece of the app should be trivially verifiable by an AI agent at runtime, and not only by a person reading code or by a test suite running offline.

The project's README defines verification as "runtime observation at the surface": you run the thing, drive it, and read what it actually shows. It assigns tests and typechecks to CI and gives the verifier a different job, which is confirming that the real artifact behaves.

For a web app, that surface is the DOM. Each component emits `data-verify-*` attributes that describe its state:

```html
<section data-verify-unit="TodoApp" data-verify-total="3"
         data-verify-done="1" data-verify-active="2" data-verify-filter="all">
```

These attributes are called the DOM contract. Agents and verifiers read the contract instead of React internals, so the internals can be rewritten freely as long as the contract holds. The helpers live in `src/verify/core/contract.ts`, and the README also points to the `verifyAttrs()` helper.

An observer also needs to know which states to produce and what should be true in them. Each component or feature therefore registers a VerifiableUnit in `src/verify/specs/`, with one `.verify.ts` file per unit. A unit has three parts. The first is a Zod schema for its props. The second is a set of fixtures, which are named, reproducible render configurations that may include imperative `act()` steps to drive interaction. The third is a set of invariants, which are predicates that must hold over the mounted DOM.